Every hand-built Claude request on Google Cloud has to put the API version in the place that its offering expects. Sending it among the headers, spelled with a hyphen as `anthropic-version`, is the format of Claude Models on Google Cloud (Anthropic managed). Writing it into the request body, spelled with an underscore as `anthropic_version`, is the format of Claude Models on Google Cloud (Google managed). Code that moves from one offering to the other therefore changes the location and the spelling together.

```text
Header        -> anthropic-version
Request body  -> anthropic_version
```